**Forced tool choice on Claude Fable 5.2 and Claude Mythos 5.2**

Forced tool choice means a `tool_choice` of `{type: "any"}` or `{type: "tool", ...}`. Both forms return a 400 error on Claude Fable 5.2 and Claude Mythos 5.2, so code arriving from Claude Fable 5 or Claude Mythos 5 must drop them. Use `auto`, state in an instruction which tool to call, and mark tools `strict: true`; JSON outputs are the other option.

```json
{"type": "auto"}
```

Organizations with customer-managed encryption keys are an exception, since strict tool use and JSON outputs are unavailable to them on these two models.